**Keeping related Cowork tasks together across devices**

When several tasks in Claude Cowork draw on the same files, context, instructions, and memory, they can be gathered into one workspace called a project. Anyone familiar with classic projects in Claude will find that Cowork handles them identically. Picking the work up on other devices is possible because newly created projects are stored in the Claude account. That storage doesn't happen for folder-based projects on Team and Enterprise plans where Chat and Cowork unified is off; those stay local to the computer that holds the folder.